**What the three context layers achieve in Claude computer use**

The three layers that Anthropic suggests for long-running Claude computer use agents are cache breakpoints, a cache-aware rolling buffer that prunes old screenshots in batches, and server-side compaction (beta) paired with client-side truncation. Anthropic's May 13, 2026 article says that with all three in place, a typical long-horizon session will hit the prompt cache on the vast majority of turns, keep total input tokens bounded well below the context window, and preserve enough history through compaction events that the agent doesn't lose track of the task.